**`ProcessMessagesWithDebug()` in the Zoom plugin**

`ProcessMessagesWithDebug()` is a debug helper from the Windows message loop troubleshooting guide in the meeting-sdk skill of the Zoom plugin (`partner-built/zoom-plugin` in anthropics/knowledge-work-plugins). It empties the application's Windows message queue with `PeekMessage` and `PM_REMOVE`, passes every message to `TranslateMessage` and `DispatchMessage`, and counts them. The count is printed only when it is above zero.

```cpp
void ProcessMessagesWithDebug() {
    MSG msg;
    int messageCount = 0;
    while (PeekMessage(&msg, NULL, 0, 0, PM_REMOVE)) {
        messageCount++;
        TranslateMessage(&msg);
        DispatchMessage(&msg);
    }
    if (messageCount > 0) {
        std::cout << "Processed " << messageCount << " messages" << std::endl;
    }
}
```